`oauth.omitResource` is a boolean in a Claude Desktop on 3P `managedMcpServers` entry that stops sign-in from sending the OAuth `resource` parameter, which normally ties the token to the MCP server. Use it only if the identity provider rejects that parameter. It carries a risk: `scope` alone then says which API the token is for, so it must name this server's app. A scope for another app is accepted, and this server would receive a token meant for that app.